On his first day, a junior developer gets access to the company's private GitHub repository of Claude Code plugins and turns on automatic refreshing. His mentor warns him that on a fresh machine with no saved login, updates over HTTPS won't come through.

The warning is right, because background auto-update, Claude Code's unattended refresh of marketplaces and installed plugins, relies on git credential helpers and never prompts. To keep a private marketplace current, he signs in to the helper first so that it holds a credential for the host. For GitHub, he runs two commands in this order:

```bash
gh auth login
gh auth setup-git
```

With the credential stored, the helper can supply it without asking, and the background check for new commits can authenticate to the repository.